To let the refusal's category pick the retry model after Claude Opus 5.6 declines a request, give the `fallbacks` parameter the value `"default"`. Expect the refusal to remain whenever its category lacks a default model. A developer who prefers to name the models passes a list of permitted ones in that parameter, which C# and Go spell `Fallbacks`. Both forms belong to server-side fallback, a beta that works on supported platforms and requires the header `server-side-fallback-2026-07-01`.